**Our analysts already use the valuation-reviewer plugin in Cowork. I assumed the Managed Agent version in anthropics/financial-services was a separately written agent. Is that right?**

No, they come from the same source. The Valuation Reviewer managed-agent template shares its source with the `valuation-reviewer` Cowork plugin, so it is not an independent rewrite. What the directory `managed-agent-cookbooks/valuation-reviewer` adds is the Managed Agent cookbook for `POST /v1/agents`. The repository's cookbook README describes each such directory as a deploy manifest that references the canonical system prompt and skills from the matching plugin, which keeps one source of truth for both surfaces.